**Going back to a saved checkpoint later, in Python**

Once the stream has finished, restoring files with the Python Claude Agent SDK takes two saved values: a checkpoint UUID (from a prompt you sent) and the session ID found on the `ResultMessage`. Open a second `ClaudeSDKClient` on that session with checkpointing enabled again, send `""` so the connection opens, and on the first message call `await client.rewind_files(target.id)` and leave the loop. In this code, `checkpoints` is your list of stored records.

```python
# During the first run
if isinstance(message, ResultMessage) and not session_id:
    session_id = message.session_id

# Later
target = checkpoints[0]  # Pick any checkpoint
async with ClaudeSDKClient(
    ClaudeAgentOptions(enable_file_checkpointing=True, resume=session_id)
) as client:
    await client.query("")
    async for message in client.receive_response():
        await client.rewind_files(target.id)
        break
```